**Q: Moving off the retiring QuickBooks connector in Claude. My plan is to hook up the new one, move my stuff over, and unplug the old one last. Correct order?**

Yes, that matches the sequence in the listing for "[Retiring] Intuit QuickBooks". It has three steps:

1. Connect the replacement, which is "Intuit QuickBooks", or "Intuit Accountant Suite [Beta]" for accountants.
2. Once connected, migrate your automations and skills.
3. Disconnect from "[Retiring] Intuit QuickBooks".

Disconnecting the old connector comes at the end, after the migration. The retiring connector is scheduled to be removed from the Claude directory on Dec 22, 2026, and to stop working in January 2027.